Checking a camera and microphone before joining is the job of `preview` in the Zoom Video SDK UI Toolkit. Cloud recording, which requires a paid plan, is `recording`, and the leave/end session button is `leave`. Picking devices or a virtual background falls under `settings`. A participant list comes from `users`, messages inside the session from `chat`, and screen sharing from `share`. Sending and receiving audio, with its button, is `audio`; the video layout with send and receive is `video`. These nine names make up the feature table of `ui-toolkit/web`, a reference skill in the partner-built Zoom plugin of anthropics/knowledge-work-plugins.